Thirty seconds after saving a change from ES256 to RS256, the maintainer of a choir's sheet-music library tests Claude account login four times. Two attempts work and two fail, and he wonders whether the save went through.

Mixed results are possible at that point. In Sign in with Claude, a beta service, a change of **ID token signing algorithm** in the Claude Console takes effect within 2 minutes. Until then, an ID token might be signed with ES256 or with RS256. A library that accepts only one of them might reject a sign-in in that window, which fits what he saw.

If his library allows it, he should accept both algorithms during the switch. If it accepts only RS256, he can retest once the 2 minutes have passed and read `alg` in the token's header to see which algorithm signed it.